An aquarium's water-chemistry tools sit on an internal MCP server that signs callers in with OAuth. The developer of the keepers' assistant plans to switch that login off, reasoning that Claude will arrive over a private link and the two must surely share one identity.

They do not share one. An MCP tunnel, a Claude Platform research preview that routes traffic to MCP servers in a private network, only transports requests. It never authenticates to the server at the far end, so a server that requires OAuth or a bearer token still expects its own credential.

The login can stay in place. While creating the Claude Managed Agents session in the Claude Console, the developer adds the tunneled server under **MCP servers** in the Create session dialog box, clicks **Connect** on that server's card, and saves the credential in a vault.